A research assistant sent a message batch of survey answers to Claude from her Rust program. Her code calls `retrieve` on the batch and gets a `MessageBatch` back, and she is unsure where the individual responses come from.

In the Anthropic Rust SDK (`anthropic-sdk-rust`), batch results have their own method. `client.messages().batches().results(BatchResultsParams)` calls `GET /v1/messages/batches/{message_batch_id}/results`. Awaiting it returns a `JsonlStream<MessageBatchIndividualResponse>`, a stream whose items are the batch's individual responses.

```rust
// params is a BatchResultsParams
client.messages().batches().results(params).await
```

The return type differs from the other batch methods she has used. `retrieve` returns a single `MessageBatch` and `list` returns `Page<MessageBatch>`, whereas `results` hands her a `JsonlStream`.